**Why logs of app message objects miss a thinking break**

An application may convert Claude API messages into its own types and back again, and a lossy conversion changes turns that were already sent. Preserved thinking, the signature check on models such as Claude Opus 5.5, catches that re-serialization and drops the later reasoning or fails the request. Dumping the application's message objects conceals the change. To see it, record the JSON that actually travels, through a proxy, a logging transport or a hook in the SDK. Where one of those is available, capture at the HTTP layer.